**Our REVIEW.md just points to a conventions doc in the repo. My PR edits that doc, and now Claude says the instructions were skipped. How do we fix this?**

Write the rule directly in `REVIEW.md` instead of linking out to it. Claude Code's Code Review skips a `REVIEW.md` that links to a file or folder the pull request changes when the review can't leave out only the lines containing that link. The **Claude Code Review** check run signals it with "they link to a file this pull request modifies, or carry more links than the review checks".

That message also covers files with more than 64 Markdown links or a malformed link, so rule those out. For the root `REVIEW.md`, check the files it includes too.